The `[1m]` suffix on model names and IDs was trimmed back in Claude Code 2.1.311. On models where the suffix has no effect, Claude Code dropped both the suffix and its label from model names and IDs. The suffix is still accepted, so the change removes it from those names without making it invalid.